Policy configured as server-managed settings in the claude.ai admin console is not fetched by Claude Code during a Cowork session that runs on your own machine in the Claude Desktop app. What Claude Code does read in that session is policy deployed to the device. That device policy is read with one exception: when your organization's Claude Desktop configuration sets `requireCoworkFullVmSandbox`.